The IT lead at a game studio notices a sign-in he doesn't recognize on a colleague's admin account. That colleague is an Owner of the studio's Claude Enterprise organization, where three MCP tunnels connect Claude to build, bug-tracking and asset servers. He is tempted to inspect only the busiest tunnel right away.

The compromise response sets a different order and scope. When an Owner's account could be compromised, secure that account first. Afterward, check every active tunnel in the organization, so all three here. For each one, the engineer who runs the stack lists the expected certificate authority (CA) fingerprints, and an Owner compares them with **Certificates** on the tunnel's page and checks each token. If only the Owner's account could be compromised, archive only a tunnel with an unknown certificate or token. If no tunnel has one, the Owner stops there and tells the engineer.